**Top-level effort and `thinking.type` stay fixed within a cached conversation (Claude API)**

Top-level effort, the request-wide control over how much Claude reasons, and `thinking.type`, the field that selects the kind of thinking, are both part of the prompt that the Claude API caches. Altering either one partway through a conversation can make the cached content stop matching, and cache hits then drop. Pick both values at the start and send them unchanged on every later request. Per-message effort is the exception that allows an effort change while the cache is kept.